Enforcing a schema in the Claude API goes together with two steps applied to a grammar: the grammar is compiled, and it is cached. The feature that does this is Structured Outputs. In code, the setting that a developer reaches for is the `format` entry under `output_config`, written in full as `output_config.format`.